**One session, one locked-down environment for Claude's browser**

Giving every session a dedicated, low-privilege container or VM limits what a Claude-driven browser can touch. Inside it, avoid root, make the root filesystem read-only where the browser tolerates it, and begin with a brand-new profile. Leave secrets out of the environment. From the host, mount nothing except the directories set up for uploads and downloads, and skip even those when none are configured. Claude's other tools should have no filesystem in common with the browser. These measures together are the host isolation that the beta browser toolset in the Claude Python and TypeScript SDKs calls for.